Running programs from the terminal, reading their output and stopping them are tasks that the Claude extension Desktop Commander covers with its process and session tools. A process is launched with `start_process`, its output read with `read_process_output` and input sent with `interact_with_process`. For stopping there are `force_terminate` and `kill_process`, and `list_sessions` and `list_processes` show what is running.